**Q: Canopy backlog list: what's on each issue row?**

Per the Canopy build plan (`prompts/canopy/BUILD_PLAN.md`) in Anthropic's archived riv2025-long-horizon-coding-agent-demo repository, each row is at least 40px high and shows:

- a checkbox for bulk selection
- an issue type icon colored by type
- the issue key, such as "CAN-123", clickable to open the detail view
- the summary, truncated with an ellipsis
- a story points badge, if points are set
- a colored priority arrow icon
- labels as colored pills, at most 2 visible plus "+N more"
- a small 24px assignee avatar
- the due date, if set, colored when overdue
- a six-dot drag handle that appears on hover